Kwame automates his organization's Claude administration with a C# job. A change request came back with an error mentioning a sandbox and restricted outbound traffic, and his older package had no name for it, so the job logged it as generic.

The error is `sandbox_egress_restricted`, and the Anthropic C# SDK added it in two steps. Version 13.7.0 (2026-11-09) added it to the write methods of the Admin API, the API for administering an organization. Version 13.11.0 (2026-11-19) added it to the Admin API plugin methods. Since Kwame's job does both kinds of call, 13.11.0 or later covers it.

Version 13.11.0 also added Claude Code managed settings to the Admin API. The upgrade has one catch: from that version, building a client throws `AnthropicException` if the app has a library compiled against a different major version of `Anthropic`.